**Staging runs of our request-rewriting layer came back clean on one Claude model. Can I take that as proof it leaves conversation history alone?**

Rerun them with `prefix_mismatch_behavior` set to `"error"` first. On Claude models with preserved thinking, a change to the system prompt, the tools or an earlier message can invalidate the thinking that follows it. The request then fails the Claude API's prefix check, which *can* produce a 400 error, so a clean run without the setting is weak evidence.

With `"error"`, the failure surfaces as an error on every model with preserved thinking. That is why it is the value to use when you test a library, proxy or gateway: a rewrite that breaks the prefix check shows up whichever of those models the test targets.